**Which `usage` numbers do I add up to guess my next request's size? Python, prompt caching on, deciding when to compact.**

For on-demand compaction on the Claude API (beta `compact-2026-09-04`), begin with `input_tokens` plus `output_tokens` from the last response. Output counts because the next request sends that reply back. Prompt caching changes the sum: `input_tokens` then covers only what follows the last cache breakpoint, so two more fields belong in it.

```python
u = response.usage  # last response from client.beta.messages.create
next_size = (
    u.input_tokens
    + u.output_tokens
    + (u.cache_read_input_tokens or 0)
    + (u.cache_creation_input_tokens or 0)
)
```

Another option is to send the same messages to the token counting endpoint. Either way, compare the result with a limit you choose below the model's context window.